**Got one solid idea, want a swipeable multi-card post. Which skill in Social Posts Skills - Automations.app, and what do I get back?**

Use social-carousel-storyboard. According to the plugin's listing in the Claude marketplace, this skill takes a coherent concept and turns it into an accessible multi-card organic social carousel. The output has four named parts: a narrative, slide copy, layout notes and a handoff. The starting point matters, since the skill is described as working from a concept that already holds together. It is one of the plugin's 15 platform-neutral Agent Skills.